Lucía builds an MCP server for a print shop and wants each call to carry a job-ticket label from the client. So far she has been squeezing it into the tool's arguments, where it clutters inputs that are really about paper and quantities.

The Model Context Protocol (MCP) specification 2026-07-28 provides the `_meta` property/parameter for this: it lets clients and servers attach additional metadata to their interactions. Her label can travel there under her own prefixed key:

```json
"_meta": {
  "io.modelcontextprotocol/protocolVersion": "2026-07-28",
  "io.modelcontextprotocol/clientCapabilities": {},
  "com.example/jobTicket": "A-17"
}
```

She has to pick her key with care. MCP reserves certain `_meta` key names for protocol-level metadata, such as `progressToken` and keys under `io.modelcontextprotocol/`, and implementations must not make assumptions about the values at those keys. Her own data belongs under a key that MCP has not reserved.